To describe growth in investment banking materials, "significant growth" or "X% growth" takes the place of "a lot of growth", and "pursuing growth" or "expanding operations" takes the place of "getting bigger". Margins get similar treatment, with "attractive margins" or "margins of X%" written instead of "pretty good margins". These three swaps come from the casual-to-professional table in the IB Terminology Reference, a file of the ib-check-deck skill in the pitch-agent plugin of anthropics/financial-services.